**Advance notice before a spend cap blocks a developer**

A developer working through a Claude apps gateway gets two alerts before reaching a spend cap. Take someone who has used 80% of a daily cap and 30% of a monthly cap: the daily cap is the most consumed, and it is past the 75% mark, so Claude Code warns them. It warns again beyond 95%. If either the developer's machine or the gateway server runs a version older than v2.1.225, the requirement for these usage warnings isn't met.